**Calling Claude Opus 5.6 or Claude Fable from an iOS or macOS app**

A developer building for iOS or macOS may want the app to call Claude Opus 5.6 or one of the Claude Fable models. A Claude Platform update on January 5, 2027 opened those models to a particular group of such apps. The group consists of apps that use App Attest.